**Q: Investment thesis format in the initiating-coverage skill?**

The Investment Thesis runs 800-1,200 words and is built on 3-5 key thesis pillars, each 200-300 words long. That structure comes from Task 5 (Report Assembly) of the initiating-coverage skill, part of the equity-research plugin in Anthropic's GitHub repository anthropics/financial-services.

Every pillar follows three rules: it leads with a key statistic, it quantifies the financial impact, and it includes a timeline. The thesis sits on pages 2-5 of the final DOCX report, which it shares with the Risk Assessment.